A freelance consultant's client, a sporting goods shop, runs everything on Amazon's cloud and wants the hosted version of its shopping assistant. He sees "No" in the Bedrock column for Managed Agents and assumes the project is blocked. The deployment guide in Anthropic's commerce-agents repository gives another way: on AWS, Managed Agents is available through Claude Platform on AWS. That service serves the same `/v1` endpoints, uses AWS authentication, expects an `anthropic-workspace-id` header, and takes first-party model ids. One catch affects his plan. The repository's deploy script sends neither the AWS authentication nor the `anthropic-workspace-id` header, so for this route he has to follow the Claude Platform on AWS guide rather than run the script as shipped.